The network team at Sofia's company is moving a server and replacing its certificate authority. They ask her which address Anthropic fetches the issuer's signing keys from and whether a custom certificate is involved.

She can read both from the `anthropic_federation_issuers` data source in the Anthropic Terraform provider, under each issuer's `jwks` attribute, which describes how signing keys (the JWKS, or JSON Web Key Set) are obtained.

`jwks.discovery` contains `discovery_base`, which is set when the discovery URL differs from `issuer_url`, the issuer's `iss` claim value. `jwks.explicit_url` contains `url`, the JWKS endpoint itself.

The certificate question has the same answer in both places: `jwks.discovery` and `jwks.explicit_url` each have `ca_cert_pem`, an optional custom CA in PEM format for TLS verification of the JWKS fetch. All of these are read-only Strings, so the data source lets Sofia see the values without changing them.